Reviewing a colleague's `main.tf` for Claude Platform resources should include a look at where the provider comes from. A Terraform provider has access to your Anthropic credentials while it runs, which means that a provider fetched from an unofficial address could read them. For the beta Anthropic Terraform provider, exactly one address is official, and the line to expect inside the `anthropic` entry of `required_providers` is this:

```hcl
source = "anthropics/anthropic"
```